The Message Batches API is a Claude API feature that processes large batches of messages asynchronously. Messages handled this way cost 50 percent of the standard API cost. Anthropic launched the Message Batches API in beta on October 8, 2024, and made it available without a beta header on December 17, 2024.